An alert fires at a garden-center chain: the newest version of a plant-care plugin has no scan verdict, and the on-call developer cannot tell whether the trouble lies with this version or is wider.

In Claude Platform's Plugins API, `reason` `scan_unavailable` (hyphenated for requests sending the `ce-plugins-2026-09-01` beta) has two meanings. Either this version's content scan could not run, or results are unavailable for now. In the second case every scanned version in the response shows it, even one whose scan is `completed`.

1. Read the version again after a few minutes, and act on a changed result.
2. Otherwise, list the plugin's versions, and act on any different result for this version.
3. If another scanned version there does not read `scan_unavailable`, this version's scan could not run, so get a new scan.
4. Otherwise, do not upload; start over.